**If a Claude Managed Agents session runs a bash command that writes a file, whose machine does that happen on? I figured I'd have to host a sandbox and a loop myself.**

You host neither. Claude Managed Agents, which is in beta, provisions a container for each session, and that container is the agent's workspace. Tool execution happens there: bash commands, file operations and code. The file from your example lands in that session's container.

The agent loop is a separate piece. It runs on Anthropic's orchestration layer and does not run inside the container. So the work is split across two places: orchestration drives the loop, and the per-session container carries out whatever the agent's tools do. Starting a second session gets you another container, because provisioning is per session.